`message_*` and `content_block_*` are the two families of event names in a Claude Messages API stream, as seen through `event.type` in the TypeScript SDK. The first family, made up of `message_start`, `message_delta` and `message_stop`, reports on the message as a whole. The second, made up of `content_block_start`, `content_block_delta` and `content_block_stop`, reports on one content block, which is a single unit of the reply such as text or a tool_use block (a tool call).